One view by someone at Anthropic yields one `anthropic_access` event, provided the access falls within what is covered. That condition matters when reading the record, since some of an organization's data on Claude Platform lies outside the coverage and access to it isn't recorded this way. The feature that supplies these events to the organization is named Access Transparency.